**Backing Claude's memory with a database, one store per user**

*Our app has many users and keeps its state in a database rather than on disk. Claude's memory tool talks about a `/memories` directory, so I take it we're stuck with a single shared folder?*

No. In the Claude API memory tool, available on Claude 4 and later models, `/memories` is only a prefix. Your handler, the code that runs Claude's memory requests, maps that prefix onto real storage, and both a per-user directory and keys in a database are valid targets. A path like `/memories/refund_policies.xml` can therefore resolve to a database key. Whichever backend you pick, one security rule applies: the handler must restrict every memory operation to `/memories` and reject paths outside it. This safeguard is called path traversal protection.